Sample code for a browser or desktop agent often begins with `client = Anthropic()`, which calls the Claude API. To run the agent through another platform, replace that client with the SDK client for the platform you use. For the Python and TypeScript browser and computer toolsets, the other platforms, all in beta, are Amazon Bedrock, Claude Platform on AWS, Claude Models on Google Cloud (Anthropic managed), Claude Models on Google Cloud (Google managed) and Microsoft Foundry.